A computer science student, Amara, is trying out a hook script for her Claude Code plugin and has three wishes. She needs an input file but doesn't want to write one from nothing, she wants more detail about each run, and she wants a shorter time limit.

The plugin-dev toolkit's `test-hook.sh`, in the hook-development skill of anthropics/claude-plugins-official, has an option for each. `--create-sample <event-type>` generates sample test input for the event type she names. `-v` or `--verbose` shows detailed execution information. `-t` or `--timeout N` sets the timeout in seconds; without it, the default is 60.

She first generates a sample for the `PreToolUse` event, then runs her script verbosely with a 30-second limit:

```bash
./test-hook.sh --create-sample PreToolUse > test-input.json
./test-hook.sh -v -t 30 my-hook.sh test-input.json
```